Fetching live exchange rates from a third-party API, or pulling in a missing library mid-run, is not possible for an Agent Skill on the Claude API. A custom financial Skill, for instance, cannot call out over the network and can use only packages that are already installed. Both limits come from where these folders of instructions, scripts and resources are run: the code execution container, which has no network access and does not allow runtime package installation.